`error_code`, nested under `error.details`, separates the monthly spend cap from a rate limit on the Claude Messages API. Both causes return a 429 `rate_limit_error`, and the spend-cap response adds this object inside `error`:

```json
"details": { "error_code": "enforced_spend_limit_reached" }
```

Other APIs that return this 429, Claude Managed Agents among them, leave the code out. On those, the `message` is the sole difference between the two causes, and it should not be matched in code.